**How to test an HTTPS server before the Claude Desktop older-servers change**

In Claude for Government and Claude Desktop on third-party (3P), commands that Claude runs in chats and tasks will stop connecting to servers that offer only older encryption. This procedure shows whether an HTTPS server needs work.

1. **Choose the targets and the location.** Test the servers on your list of allowed hosts and those that your plugins' command-line tools reach. Where the list holds a wildcard like `*.example.com` or `*`, test the servers that users have Claude connect to. Work from your users' network.

2. **Confirm the tool.** Open a Bash terminal and run `openssl version`. The output must begin with `OpenSSL` and show version 3 or later. Windows users can use Git Bash or Windows Subsystem for Linux (WSL). On macOS, install OpenSSL first: the built-in `openssl` is LibreSSL, and it can give wrong results.

3. **Run the check** with your server's name and port:

```bash
openssl s_client -connect git.example.com:443 \
  -cipher ECDHE+AESGCM -groups P-256:P-384:P-521 \
  </dev/null 2>&1 | grep -E 'Cipher is|sigalg'
```

   When users go through a proxy, insert it after `s_client`, for example `-proxy proxy.example.com:8080`.

4. **Act on the first result that matches**, in this order:
   - No output: the check didn't run or never reached the server. Drop the `| grep` part to see the error.
   - `Cipher is (NONE)`: rule out a wrong port or a blocking firewall or proxy, then update the server's configuration.
   - A `sigalg` value starting with `dsa` or `DSA`: the certificate needs replacing.
   - `Cipher is` plus a cipher name: no change is needed.

5. **Repeat the command** after every change.